While debugging a failed release, a user pastes a deploy token into a build-log assistant running on `claude-opus-5-6`. The developer deletes the token from the stored history, and the Claude API answers the next request with a 400: a `thinking` block "is bound to a different conversation". The deletion changed content before the block, which fails the preserved-thinking prefix check.

The usual quick remedy is setting `thinking.block_binding.prefix_mismatch_behavior` to `"drop_block"` with the beta header `anthropic-beta: thinking-binding-controls-2026-08-01`. This situation is an exception. When the edit removed a secret, personal data, or injected text, the developer should remove the thinking from the history by hand instead of sending `"drop_block"`. The same applies when requests turn thinking off. Deleting just the single block that the error names isn't enough, and resending the request unchanged can't work.